A vaguely worded description makes a Claude skill activate less accurately, according to Anthropic's November 19, 2025 guide "How to create Skills." The reason lies in how activation works. Claude compares each skill's description, the SKILL.md field that says when the skill applies, with what the user has asked and judges how relevant it is. That judgment rests on semantic relationships, which the guide says Claude understands, and it is not a matter of matching keywords. The guide's name for this relevance check is skill triggering.